A greenhouse operator used to get an agent-written climate summary every morning. One run failed, and nothing has arrived since. The developer finds no later attempts at all.

The summaries come from a scheduled deployment in Claude Managed Agents (beta), which starts sessions on a schedule. When the model that a deployment uses is retired, the next scheduled run fails and the deployment stops starting sessions. That matches the single failure followed by silence.

To fix it, the developer moves the deployment to a new agent version that uses a supported model. Updating the agent creates that version, but a scheduled deployment keeps the old version until it is moved. An agent can therefore show a current model while its deployment still depends on the retired one. Retirement dates appear on the Model deprecations page, so the move can be made ahead of time.